**Privileges of lifecycle hooks**

Lifecycle hooks, the scripts that replace stages of a Claude Code self-hosted runner's per-session pipeline, execute with the runner's own privileges. The session's child processes share the same UID. For that reason the hooks directory, set with `--hooks-dir <path>` or `SELF_HOSTED_RUNNER_HOOKS_DIR`, should be mounted read-only or baked into the image, which keeps session code from modifying it. This guidance covers self-hosted environments, a public beta available on Team and Enterprise plans.